To make AI edits in a Roam graph easy to find and review, they are recorded under a separate author. That author is shown as "(AI)", and all of Claude's changes in the graph are attributed to it. This attribution is a feature of the Roam Research connector, the Claude marketplace integration that lets Claude read, search and write in Roam Research graphs.